**Breaking out cost by claude.ai Project**

Only Claude Enterprise organizations can split spend by claude.ai Project, and the report identifies each Project by an ID such as `claude_proj_...` or `chan_...`, not by its name. An organization without access to the dimension receives a 400 for grouping or filtering on it. The Project grouping is also incompatible with RBAC groups, whether through `group_by[]=rbac_group_id` or through the `rbac_group_ids[]` filter. The dimension is `claude_project_id` in the Claude API's Get Cost By Dimension endpoint (`GET /v1/organizations/analytics/cost`, in beta).